A chess-coaching app keeps answering a student while an older stretch of the lesson is summarized in the background. By the time the summary lands, six more messages exist, some holding Claude's reasoning about an endgame. The developer plans to strip that reasoning, assuming the swap will spoil it.

Stripping is unnecessary. With on-demand compaction on the Claude API (beta `compact-2026-09-04`), adopting the `compaction` block replaces only the messages that were sent for summarizing. Everything appended since stays in the history, `thinking` blocks included. Under preserved thinking, where the API checks replayed thinking against the conversation that came before it, those blocks keep verifying.

Conditions apply: the model must be able to read that thinking, each compaction request since it was produced must have run on a model with preserved thinking, and `system` and `tools` must stay as the compaction request had them.